**A blank frame in a Code session**

Noor, a data engineer, sees an empty frame where her pipeline viewer should be. It loads a charting library from a public website, and it rendered fine on a colleague's test laptop.

The viewer is an MCP App widget from a server that Claude Code connects itself, shown in a Code session in Claude Desktop on 3P (19.9903.0 or later, on the device or in WSL). Such a widget can load only from public websites that it names and that `allowedEgressHosts` allows, so one that needs any other host can stay blank. The widget must name the library's host, and an administrator must allow it in the key.

With `allowedEgressHosts` unset, results differ by device. Where the unset key turns on the sandbox, the widget loads from no website. On a device with only the local configuration file, it loads from every public website that it names.